A customer-support platform's proxy reads caps for one Claude workspace, finds nothing about the model it calls, and switches its throttle off. That reading is wrong. The Rate Limits API's workspace endpoint, `/v1/organizations/workspaces/{workspace_id}/rate_limits`, returns only overrides by default. A rate limit group (a set of limits that several models can share) that is absent from `data` has no workspace override at all. The workspace then inherits the organization-level limits for that group, and it is not unlimited.

The proxy can fetch the fallback from the organization endpoint, using the Python SDK and an Admin API key:

```python
client = anthropic.Anthropic()

org_limits = client.organization.rate_limits.list(model="claude-opus-5-6")
```

Alternatively, it can repeat the workspace request with `include_inherited=true`, which reports the workspace's applicable limits, both overridden and inherited, in one request.